The overview of the use case guides is at https://platform.claude.com/docs/en/about-claude/use-case-guides/overview. These guides are a Claude Platform learning resource about building common use cases with Claude. They are in-depth, and they are production guides. That focus distinguishes them from Courses, which give step-by-step lessons, and from the Claude Cookbook, which gives replicable code samples and implementations.